Once a legal workflow has been completed, a team member may want a copy of the signed document it produced. Claude can fetch a download link for such documents from finished workflows. It does so through the Chamelio connector, which Chamelio, a platform for in-house legal teams, offers on the Claude marketplace.